# Enforced controls and a prompt rule in the daily-brief agent

The security notes of the daily-brief quickstart, a scheduled Claude Managed Agents project in `anthropics/claude-quickstarts`, begin from one premise: the agent reads text that other people wrote, and any of that text can try to steer it. The protections differ in where they are enforced.

**GitHub: enforced by the token.** Every GitHub tool runs without approval, so the token is the control. Because it is read-only, an instruction planted in a message or pull request cannot write to a repository.

**The user's rules: enforced by the filesystem.** The `preferences` memory store is mounted read-only, so the agent cannot edit the rules it follows. The README adds that `proposals.md` should be treated as untrusted text when the user reviews it.

**Network: enforced by configuration.** `environment.yaml` lets the sandbox reach only `slack.com` and the GitHub MCP server. The toolset's `web_search` and `web_fetch` run outside the sandbox, where that allowlist does not bind them, so `agent.md` disables both. The README says the two measures together leave injected text no route out except the destination channel.

**Slack posting: partly a prompt rule.** The limit on posting is channel membership, not scope. The bot token can post to any channel the bot has joined, and the bot has to join the source channels in order to read them. The run steps tell the agent to post only the brief, and only to the destination, but that instruction is a prompt rule. The README's advice is to keep the bot out of channels it does not need.